**Taking away model access while keeping the account**

An office manager at a regional health agency handles user accounts but never chats with Claude. Her director wants her off a seat tier without losing her ability to administer the team.

Claude for Government supports this through the **Seat tier** dropdown on each user's card on the **Users** page. It moves a person to a different tier or back to **Unassigned**. An unassigned user has no model access, yet keeps their account and any admin access, so the office manager can still open the admin portal as an Owner. One limit applies: an Owner can't change a Primary Owner's seat tier. If her directory provisions her, provisioning can also overwrite the Unassigned setting.